# Two engineers discuss a marketplace hosted on GitLab

Priya and Tom administer a Claude Enterprise organization and want to test a plugin marketplace, a directory with a `marketplace.json` that declares plugins, using the Plugins API and the Python SDK.

**Tom:** Our repository is on GitLab. Can I hand its URL to `validate_repository`?

**Priya:** That endpoint reads public github.com repositories only, and it reads them anonymously. For another host, or for a private repository, you zip the marketplace directory and use `validate_archive`. A private GitHub repository sent by URL gets reported as not found, and you may also see `marketplace_repo_sign_in_required`, meaning a GitHub sign-in is needed.

**Tom:** What does the upload look like?

```python
import anthropic

client = anthropic.Anthropic()

with open("marketplace.zip", "rb") as archive:
    report = client.organization.plugin_marketplaces.validate_archive(archive=archive)

print(report.valid, report.total_plugin_count)
```

**Priya:** On the wire it is `multipart/form-data` with a single part called `archive`, sent as a file part that has a file name. Any extra form field is refused. If `total_plugin_count` prints `0`, `marketplace.json` may not have been readable.

**Tom:** Does the zip our host generates qualify?

**Priya:** One wrapping folder is fine, and so are files at the root. Keep it to 32 MB or less, compressed with DEFLATE or STORE. The report's `commit_sha` will show whatever commit the host put in the ZIP comment, if any, and nobody verifies it.

**Tom:** Two of our plugins point at sources outside the repository. Does uploading cover them?

**Priya:** Only partly. An outside source on GitHub is still read anonymously, so a private one shows up as not found. A source on any other host is not fetched by either endpoint. That plugin normally gets the `marketplace_validate_source_not_checked` warning, and its real check happens when the marketplace synchronizes.